A feature that lists a minimum Claude Code version also sets a minimum release for anyone using it through the TypeScript Agent SDK. To find that release, read the patch number, which is the last part of the version. A requirement of Claude Code v2.1.191 is met by TypeScript Agent SDK v0.3.191 or later, since that SDK release bundles Claude Code v2.1.191. The mapping works because the SDK version follows the bundled Claude Code version.